**I'm a technical writer and don't write much code. I assumed that only developers can move up in the MCP project. True?**

That assumption is mistaken. SEP-2148, the Model Context Protocol's "MCP Contributor Ladder" proposal created on 2026-01-15, includes a principle called Multiple Growth Pathways. It lists four kinds of work that lead to advancement: code, specification work, documentation and community building.

Documentation is therefore a recognized route up the ladder. You are still subject to the ladder's Earned Trust principle, which looks for meaningful contributions that align with project goals, good judgment and sustained engagement, not tenure alone. Keep in mind that SEP-2148 is Final and records the design as accepted, without later changes.